Three things change in Java code when a Claude Message Batch, an asynchronous group of Messages API requests, needs the 300,000 `max_tokens` cap. The submission moves to `client.beta().messages().batches()`, since the larger cap is a beta feature. The `BatchCreateParams` import switches to `com.anthropic.models.beta.messages.batches`. Finally, the outer `BatchCreateParams` builder, not a request's `Request.Params`, receives `.addBeta("output-300k-2026-03-24")`. These steps apply to supported models only; batches on Claude Opus 5.6 or Claude Sonnet 5.6 can't get the higher cap from this beta.